Halfway through tech week, a stage manager's cue-sheet assistant sometimes forgets all of Act One. Other times it seems to be rereading rehearsal notes that were already condensed. The error dashboard is empty.

The assistant uses on-demand compaction on the Claude API (beta, header `compact-2026-09-04`): Claude returns a `compaction` block summarizing the chat, and the app swaps it in for the old messages. Two faults in that swap can get through with a successful response. If a later request omits the block, Claude receives no summary, which explains the lost act. If summarized messages remain after the block, the API passes them to Claude again, which explains the rereading.

Since a clean response proves little here, the developer should inspect the outgoing `messages` directly. Exactly one `compaction` block belongs at the front of every later request, and none of the messages that it summarized should still be present.